**Q: I inherited an OpenAI Agents SDK app that I have to port to the Claude Agent SDK. What are the guardrail decorators in it actually doing?**

In the OpenAI Agents SDK (`openai-agents` 0.9.3, Python), `@input_guardrail` validates the user's message and runs concurrently with the agent, while `@output_guardrail` validates the agent's final answer. Both kinds are registered on the `Agent` object, as in `Agent(input_guardrails=[...])`. A guardrail blocks by returning `GuardrailFunctionOutput(tripwire_triggered=True)`, which raises `InputGuardrailTripwireTriggered`, or the output variant for an output guardrail.

```python
@input_guardrail
def has_dollar_amount(ctx, agent, user_input: str) -> GuardrailFunctionOutput:
    has_amount = bool(re.search(r"\$\d+", user_input))
    return GuardrailFunctionOutput(
        output_info={"has_amount": has_amount},
        tripwire_triggered=not has_amount,
    )
```

When you move to the Claude Agent SDK, these checks become plain functions called from your run function.